The Pitch plugin for Claude, listed in the Claude marketplace, includes these tools for building and editing presentations:

- `create-presentation`
- `create-presentation-with-variables`
- `add-slide-from-template`
- `compose-slide`
- `delete-slide`
- `create-theme`

By their names, two of these create presentations, three act on slides and one creates a theme. They are part of a longer tool list on Pitch's marketplace page.